`@anthropic-ai/sdk`, `@anthropic-ai/sdk/helpers/beta/zod` and `zod` are the three modules that a streaming tool-use program imports in the Claude TypeScript SDK. The first supplies the `Anthropic` client class, the second supplies `betaZodTool` for defining tools, and the third supplies `z` for input schemas. The tool runner is a beta feature and is reached through `client.beta.messages.toolRunner(...)`.

```typescript
import Anthropic from "@anthropic-ai/sdk";
import { betaZodTool } from "@anthropic-ai/sdk/helpers/beta/zod";
import { z } from "zod";

const client = new Anthropic();
```